Reads got their setting first in Claude Code. At the time Anthropic announced a way to keep the Write, Edit, and NotebookEdit tools inside the project, a matching setting for reads was already available. The newer one, under which those three tools refuse any path outside the working directories, needs Claude Code 2.1.314 or later and is named:

```
permissions.blockWritesOutsideWorkingDirectories
```